`POST` is the HTTP method for every budget operation in Claude Managed Agents (beta `managed-agents-2026-04-01`) over raw HTTP. A budget is a hard spend cap on one session, and the URL and body determine what happens to it:

- `POST /v1/sessions` with a `budget` object sets the cap. Creation is the only moment one can be added.
- `POST /v1/sessions/$SESSION_ID` with a new `budget` object changes the cap, which must exceed the list cost consumed so far.
- `POST /v1/sessions/$SESSION_ID` with `{"budget": null}` removes the cap permanently.

Here `$SESSION_ID` stands for the ID returned at creation, such as `sesn_abc123`.